A public library network shows plugin repository health on a staff status page with gray, red and amber lights. The lights come from a lookup table of known codes, and any new code leaves a blank tile.

Marketplace validation reports from the Claude Enterprise Plugins API use stable codes, but more might be added. An unrecognized code takes its meaning from where it sits. In `manifest_error_code`, the content could not be validated. As `error_code` on a `plugin_errors` entry, the plugin would be skipped. As `error_code` on a warning, validation found no reason to skip the plugin. This Python function picks the light from the parsed JSON report without any table:

```python
def light(report: dict) -> str:
    if report["manifest_error_code"]:
        return "gray"   # nothing could be validated
    if report["plugin_errors"]:
        return "red"    # at least one plugin would be skipped
    if report["plugin_warnings"]:
        return "amber"  # warnings only
    return "green"
```